**Responses got slower after we adopted Claude Sonnet 5.6. Parameter fix or prompt fix first?**

Parameter first. Thinking takes time, and Claude Sonnet 5.6 can't turn it off, so begin by setting effort to `low`. In a Python Messages API call:

```python
output_config={"effort": "low"}
```

At that level the model thinks less and can skip thinking on simpler requests, though it checks its work less.

Prompting comes second. If `low` effort still leaves responses too slow, prompt the model to think less. That step carries a warning: it can lower quality, especially on tasks that need reasoning. Compare output on your harder cases before and after you add the instruction.